Someone who uses a gateway on a machine without managed settings can have Claude Code bypass the pre-sign-in probes of `api.anthropic.com` and `platform.claude.com`, starting with v2.1.295. Older versions performed the first-run check in this situation. What triggers the skip is a gateway named through two keys, `forceLoginMethod` and `forceLoginGatewayUrl`, in the user's personal `~/.claude/settings.json`.